**Q: I'm about to schedule a daily dashboard check with Claude Tag. How do I make sure the posts look consistent from day to day, so people can skim them?**

Name the output format in the scheduling message itself. When the schedule says something like "one line per service," every post from Claude Tag reads the same way. For example:

```text
@Claude every morning at 7, check the service dashboards and post one line per service: green, or what's off and since when.
```

Here the format is one line per service, and each line says either green or what's off and since when. Post the message in the Slack channel that receives your alerts, which needs a Monitoring connection such as Datadog, Sentry or PagerDuty.